**Q: I'm new to this. What do I need installed or signed up for before I try the Slack example for Claude Managed Agents?**

The Slack × Claude Managed Agents quickstart (`managed-agents/slack` in anthropics/claude-quickstarts) has five prerequisites. You need Bun, which runs the server. You need version 2.0 or later of the `ant` CLI, a command-line tool that you can install with Homebrew:

```bash
brew install anthropics/tap/ant
```

A public HTTPS tunnel such as ngrok is also required, along with `@anthropic-ai/sdk` ≥ 1.0.0. The last item is Anthropic auth, which you can get in either of two ways: run `ant auth login` once, or use an API key from platform.claude.com.